Claude Tag Bundle credentials, managed through the beta Claude Tag API for Claude Enterprise organizations, let Claude call outside services from Slack. They fit four situations:

- You want Claude to call a service that takes an API key, a password or a private key.
- A pipeline or a secrets manager rotates your secrets.
- You must audit which credentials a Bundle holds.
- You need Claude to stop using a credential.